An administrator for a nonprofit has a calendar reminder to launch a Gmail sorting script by hand every hour, and she often misses it. She wants the computer to handle the hourly start.

The Accounting Email Listener, the Python script in the email-agent demo of anthropics/claude-agent-sdk-demos, can be scheduled with cron for periodic checks. She runs `crontab -e` and adds a line on the hourly schedule `0 * * * *` that changes into the email-agent directory and runs the script, putting her own directory in place of the path shown:

```bash
0 * * * * cd /path/to/email-agent && /usr/bin/python3 accounting_email_listener.py
```

The listener defaults to continuous mode, which keeps running. Single run mode runs once and exits and is the one suited to cron jobs, so she edits `main()` in `accounting_email_listener.py` to call `listener.run_once()`.